**Q: Claude Fable 5.2 attempts look three times cheaper at a 16k output cap. What's the catch?**

Most of those cheaper attempts failed. Anthropic ran Claude Fable 5.2 on an internal set of repository tasks at `high` effort, its Messages API default, with 133 tasks scored per cap:

| Output cap (tokens) | Solved | Cost per attempt (list prices) |
| --- | --- | --- |
| 16,384 | about 20% (19.5% and 21.1%) | $6 USD |
| 64,000 | 77.4% | $19 USD |

Moving to 64,000 roughly tripled the cost per attempt and nearly quadrupled the solve rate. A 128,000-token cap gave 78.2%. The 64,000 and 128,000 figures are single runs, and a turn that reached the cap ended its attempt.